A developer building a contract review tool on the Claude Messages API sends tool definitions that rarely change, a style guide that changes monthly and a clause library that updates daily. She wants each part reused separately, but she has marked only one spot in the prompt because she assumes every extra marker carries a fee.

Those markers are prompt caching breakpoints, set with `cache_control` on content blocks, and they have no price of their own. The bill has three items: cache writes when new content is stored, cache reads when stored content is used, and regular input tokens for anything uncached. Adding breakpoints, up to the limit of 4, doesn't raise costs, because charges follow what is actually cached and read. She can place one after the tools, one after the style guide and one after the clause library, which lets those sections be cached independently.